**Telemetry config can't break an upgrade, can it? I was going to leave our tracing setup untouched when we move self-hosted Claude Managed Agents to 0.20.0.**

It can, so check it first. The 0.20.0 upgrade calls for a review of headers and telemetry if you export traces, set the `OTEL_LOGS_EXPORTER` variable, or use the `inference.headers` setting. Any one of the three puts you in scope, and exported traces are enough in your case.

Three outcomes are possible if you skip the review: your server might not start, it might export its log, or its MCP calls and model calls might be rejected. Do the check before the maintenance window.